Priya is building a browser-based tutoring app, and she has just created her Zoom Video SDK for Web client. She wants one object that controls the camera, microphone, background and screen sharing, but she can't tell where it lives or when she can get it.

The API reference in the partner-built Zoom plugin (anthropics/knowledge-work-plugins repository) puts that object at Level 2 of the SDK hierarchy. It is called Stream, and it handles media operations: video, audio, virtual background, screen share and processors. It sits under the singleton `VideoClient`, which sits under the `ZoomVideo` module. She gets it with `getMediaStream()`, which must be called after joining the session.

```typescript
const client = ZoomVideo.createClient();
await client.init(language, dependentAssets);
await client.join(topic, token, userName);
const stream = client.getMediaStream(); // after join
```